**Cover note for a patch set: latency changes to a Claude API ticket router**

*A hypothetical handoff from one engineer to another.*

Attached are four patches, one per change, none committed. Keeping them separate means the effect of each on the workload can be told apart. Committing waits for your word.

| Patch | Change | Tag |
|---|---|---|
| 1 | Static content first, for prompt caching | *measured* |
| 2 | Independent read-only tool calls run concurrently | *measured* |
| 3 | Shorter system prompt | *quality not checked* |
| 4 | Lower effort | *proposed* |

*Measured* means the change was timed and also checked on our eval, the quality test suite. *Quality not checked* means it was timed at most. *Proposed* means it is still only a proposal.

**How they were tested.** Patches 1 and 2 each ran alone against the current setup. Both helped, so I ran them together as well, because separate gains don't simply add up.

**How to read the contribution figures.** Each figure in the report is that change's own measured ratio from its solo test, and it is labeled that way. After a search over configurations, the report would instead show how the result moves when only that change is removed.

**Why patch 4 is untested.** Once model and effort are in play, or many levers compete, a search over configurations is the better fit. It needs your approval for the spend.

The report closes with where the time goes, what was tried and what happened with each option, and what's left with the next step.